Lucia, a cloud engineer, runs Claude Code through Bedrock. Her shell has `AWS_REGION` set for other tooling, and Claude Code ends up with the cross-region inference profile derived from that value. She would like a different profile without touching a variable that her deployment scripts depend on.

An environment variable covers this case. Claude Code 2.1.224, dated August 7, 2026, added `ANTHROPIC_BEDROCK_REGION_PREFIX` for Bedrock. Setting it made Claude Code prefer a specific cross-region inference profile over the one worked out from `AWS_REGION`.

Lucia can leave `AWS_REGION` alone and set `ANTHROPIC_BEDROCK_REGION_PREFIX` in the environment where she launches Claude Code. Running `claude --version` first shows whether her install is 2.1.224 or newer.